A developer who uses an Anthropic SDK can name the models that should get another try at a refused request and let the SDK do the retrying. Refusals of this kind come from safety classifiers on some Claude models. The retry is carried out by an SDK middleware that works from the fallback models you list, and the feature is called client-side fallback.